**I filter the Compliance API security posture response on `status == "passed"` to find passing automatic controls. That catches them all, right?**

No, it misses three statuses. An automatic control, meaning one whose result comes from a check of the current value against the recommended value, has four statuses that carry the rating `passed`:

| `status` | What it means |
| --- | --- |
| `passed` | The current value meets the recommendation. |
| `matches_profile` | The current value is equal to the recommendation. |
| `exceeds_baseline` | The current value is stricter than the recommendation. |
| `failed_check_accepted_risk` | The check fails, but an accepted risk is in effect. |

Filter on `rating` to collect all four. Pay attention to the last one: it is rated `passed` and appears as Passed on the Security posture page even though the underlying check is failing.